To begin receiving events from the present moment, with nothing earlier, an MCP client sends `null` as its cursor (its position in the event stream). It also names the event it wants and supplies arguments, and it chooses among only those delivery modes (poll, push or webhook) that this event type lists. That is the subscription step of the MCP Events extension, currently in Beta.